To judge a refused call to one of your IAM roles, look at what the request carried. If it had your external ID and a source identity that role accepts, the refusal shouldn't have happened, and an AWS organization policy might be blocking Anthropic. If either value was absent or incorrect, the role did what it's required to do. For Amazon S3 buckets used as customer-owned storage in the Enterprise Frontier Safeguards beta, requests of that second kind come from **Test setup** and Anthropic's daily check.